A developer on a game studio's dialogue tool retries declined Claude batch requests by copying each one whole and changing only the model name. To be cautious, the same script strips from the conversation history every thinking block, the content that holds a model's reasoning from earlier turns.

The script puts its effort in the wrong place. When a request in Claude Message Batches comes back with the stop reason `refusal` and is retried on another model, the request's settings must fit that second model. Values chosen for the first model need a check before they are reused. Thinking blocks, on the other hand, can stay in the history.

The developer can drop the stripping step. In its place goes a review of the `params` of each retry against the second model, for example `claude-opus-4-8`, before the new batch is created.